A bedtime-story app swaps a placeholder hero name for the one a child picked, looping over the whole conversation and rebuilding each turn's blocks. Its copy line, `{ ...message, content: blocks }`, stops compiling under the Anthropic TypeScript SDK v1.

`MessageParam` is now a union of user, assistant and system types, and system `content` is limited to a string or text blocks (plus `tool_addition` and `tool_removal` blocks in `beta`). A message of unknown role might be the system one, so the code must check `role` before replacing content:

```typescript
const copy: Anthropic.MessageParam =
  message.role === "system" ? message : { ...message, content: blocks };
```

System messages pass through unchanged, and the other roles get the new blocks. A `role` check is equally required before adding content blocks to an any-role message, and before reading `clear_at` or `output_config`, which in `beta` only the system type has.